To have Claude work on a task with a body of existing knowledge as context, start the Claude Cowork session, or a chat, from a project. This works on every surface, except that a project tied to a local folder can host Cowork sessions only on desktop. Output that should be kept has to be added by hand, because Cowork leaves the contents of a project unchanged.